**Q: G2 plugin for Claude: how many tools, and what are they called?**

Nine. The G2 MCP server, listed as a plugin on the Claude marketplace, brings real-time Buyer Intent and review insights from the G2 platform into AI workflows. Its tools fall into three groups by the verb that begins each name.

Two start with `browse`: `browse_competitive_intelligence` and `browse_product_buyer_intent`.

Four start with `list`: `list_categories`, `list_my_products`, `list_product_reviews` and `list_products`.

Three start with `show`: `show_category`, `show_product` and `show_product_review`.

Categories, products and product reviews each appear in both a `list` name and a `show` name, while competitive intelligence and product buyer intent appear only under `browse`.